**I've been pasting my sales data into the prompt as text. What I really want is for Claude to analyze it and make charts. Is there a better way?**

There is. Pasted data gets read as text. For analysis, upload the dataset through the Claude Files API and pass it to the code execution tool. The content block for that is `container_upload`, which carries the ID from your upload response:

```json
{
  "type": "container_upload",
  "file_id": "file_011CNha8iCJcU1wXNR6q4V8w"
}
```

Include this block in the user message of a Messages API request that uses the code execution tool. Data analysis and visualization are what `container_upload` is for, whereas a `document` block serves text analysis. Files that the tool creates, such as charts, can be downloaded afterward through the Files API.